**Gateway keys blocked when Claude Code starts**

Developers whose LLM gateway key is refused at Claude Code startup, whether it comes from an `apiKeyHelper` command, from `ANTHROPIC_AUTH_TOKEN`, or from `ANTHROPIC_API_KEY`, are unable to go any further. A forced-login key in the machine's managed settings produces this result: the presence of `forceLoginOrgUUID` or `forceLoginMethod` is enough, whatever value it holds. An administrator who distributes a gateway credential should leave both of them out of managed settings, and should leave out `forceLoginGatewayUrl` as well.